Three cards sit unordered on a survey-analysis startup's project board: "tag qualifying clients", "route their requests separately" and "find out who qualifies". The tech lead needs a sequence.

These cards map onto Claude Platform's workflow for offering zero data retention (ZDR) to end customers, the startup's own clients, on the certain models that the eligibility check covers:

1. Check each end customer against Anthropic's criteria. One way is to match clients against Anthropic's eligibility list on the startup's own systems.
2. Separate eligible traffic from other traffic.
3. After creating user profiles, mark the eligible end customers as well.

The list becomes available only once the company accepts the **Platform Zero Data Retention terms**. Accepting them too early can give ZDR to ineligible end customers, so the lead should read up on separating traffic before accepting.